Deleting a logo and replacing a logo face different conditions. If removal of the logo or the homepage is all you're doing, the change can go for review with no proof of the homepage's domain. Replace the logo, or make any other change that needs review, and the homepage has to be on a domain that reads **Proven** in the Claude Console. This condition belongs to the domain rules for Sign in with Claude apps (beta).